Scrolling by eye through full container output is how a developer at a furniture-rental firm has been checking her startup, since she works in Windows PowerShell and her notes only list `grep` commands.

Her project is the MCP tunnels quickstart for Claude Platform, a research preview feature that connects Claude to a private MCP server through a proxy and `cloudflared`. The PowerShell form of the log checks uses `Select-String`:

```powershell
docker compose logs mcp-proxy | Select-String "route configured"
docker compose logs cloudflared | Select-String "Registered tunnel connection"
```

On macOS and Linux the same two logs are piped to `grep` with the same search strings. Either way, expect one `route configured` line for `echo` and four `Registered tunnel connection` lines. Empty output just after `docker compose up -d` calls for a rerun a few seconds later.